SDK tracing, the OpenTelemetry tracing done by the Anthropic SDK, captures three things that API tracing from the Claude API leaves out. The first is client tools run by the tool runner. The second is tools in a self-hosted sandbox. The third is other requests from the SDK, such as uploading files. All three remain available when SDK tracing runs together with API tracing.